**Q: Merchant agent skills in Anthropic's commerce blueprint repo: what ships?**

A: The repository for Anthropic's blueprint for commerce agents on Claude ships the merchant agent's capabilities as skills in four areas. One covers sales analytics, another catalog and inventory management, and a third marketing and promotions. The fourth is in-portal UI, such as charts and dashboards. The merchant agent is the blueprint's agent for the people running the store, as distinct from the shopping agent that customers use inside the company's app or website.